**Showing that a Managed Agents session is thinking**

An application may want to tell its user that an agent is currently reasoning. Claude Managed Agents sessions have extended thinking turned on by default, and the session's event stream reports thinking progress. That signal suits a progress indicator, but it cannot supply reasoning text to display, because no thinking content is included. The events to watch for are named `agent.thinking`.